A city transit app has a Java module that turns service alerts into plain language with Claude. The module's author has assembled her own tracing pipeline and wants this one Claude client to use it directly, without registering anything for the whole application.

The Anthropic Java SDK accepts a specific OpenTelemetry tracer provider per client. A tracer provider is the object, such as an `SdkTracerProvider`, that holds the span processors handling recorded spans. It is set with `.tracerProvider(tracerProvider)` on the `OpenTelemetryOptions` builder, and the built options are passed to `.openTelemetry(...)`.

```java
var tracerProvider = SdkTracerProvider.builder()
    .addSpanProcessor(SimpleSpanProcessor.create(LoggingSpanExporter.create()))
    .build();

var client = AnthropicOkHttpClient.builder()
    .fromEnv()
    .openTelemetry(OpenTelemetryOptions.fromEnv().toBuilder()
        .tracerProvider(tracerProvider)
        .build())
    .build();
```

This provider prints each span to the console. Building the options from `OpenTelemetryOptions.fromEnv()` preserves whatever else `fromEnv()` read.